A startup founder is sketching a fitness app with live classes. He has no Zoom credentials yet, but he wants help deciding which of Zoom's toolkits fits before he commits to one.

The Zoom Plugin for Claude, a partner-built plugin in Anthropic's knowledge-work-plugins repository, handles this without any connectors, meaning without its live Zoom MCP servers. In that standalone mode Claude relies on the bundled skills and reference material, and it can:

- choose the right Zoom surface for a new integration;
- plan SDK, REST API, webhook, OAuth, and MCP implementations;
- compare Meeting SDK vs Video SDK vs Zoom Apps vs REST API;
- debug architecture, auth, event-delivery, and integration mistakes;
- use the deep Zoom reference library bundled in `skills/`.

He can install the plugin locally and ask for the Meeting SDK, Video SDK, Zoom Apps, and REST API comparison with no tokens exported.